**Signing in to the company's LLM gateway as a developer**

A developer whose organization offers company-account sign-in to its LLM gateway, supported in Claude Code v2.1.347 or later, signs in on each computer they use. In VS Code, sending a message brings up a sign-in screen, where the developer chooses **Cloud gateway** and then **Sign in**. In a terminal, the developer starts `claude`, presses Enter on the sign-in screen, and completes the sign-in on the browser page that follows. If that screen fails to open on its own, the command that brings it up is `/login`.